Back-fill on a Claude for Manufacturing dashboard, meaning the storing of records for earlier production days, runs once, on the run that creates the dashboard. After that, each run writes its own production day, and re-running an earlier day overwrites that day's record by key. When there is no history at all, the trend panel says so in a sentence, *"First run: no stored history yet. The trend starts tomorrow."*, and week-over-week is skipped instead of shown empty.